A teacher may give a standard's code in a format that differs from the one stored in the Learning Commons Knowledge Graph, and that is the likely cause when a search by code comes back empty. The way to learn the graph's format is to search by keyword instead, read the real `code` values on the standards returned, and try the code search again. This recovery path is what the `k12-lesson-plan-creation` skill in anthropics/k12-teacher-skills prescribes for `find_standard_statement`.